Hana leads a small mobile team and is asked to approve one more integration for Claude Code. Her engineers want to hook it up to the service that collects their app's crash reports, and she asks what Claude would actually do once connected.

The integration is Sentry MCP, a Model Context Protocol server that links Claude to Sentry. The MCP reference of the claude-automation-recommender skill, in the claude-code-setup plugin of anthropics/claude-plugins-official, states its value this way: "Claude can investigate Sentry issues, find root causes, and suggest fixes." The same reference lists the server as best for error tracking and debugging.

If Hana approves, the reference recommends checking `.mcp.json` into git so that the whole team gets the same MCP servers. Configuration problems can be identified with:

```
claude --mcp-debug
```